An IT administrator supporting a legal department gets a request from the deal team. The seller's documents are hosted on Datasite, and the lawyers want their assistant to connect to it. He looks through the integrations and cannot find it.

It is absent because the Corporate Counsel Plugin (corporate-legal) in Anthropic's claude-for-legal repository lists only Slack, Google Drive and Box as the integrations it ships with. Intralinks, Datasite and other connectors for virtual data rooms (VDRs, the repositories that hold deal documents) are not among them.

They can be added, on one condition. The plugin's README says these connectors "can be added to `.mcp.json` when partner URLs are available." That file is where the plugin's MCP servers are configured, at the repo or user level. Until a connector is set up, the plugin falls back to file output, with drafts and tracker files written to local disk.